**Why did my stream return a refusal during a tool call instead of falling back?**

*Server-side fallback beta is on for my Claude API agent. It refused in the middle of a tool call and never switched models. Can fallback models not use tools?*

They can call tools just as the requested model can. You hit a streaming limit: a refusal isn't retried while a tool-use block is still open, whether the tool is a client tool, a server tool or an MCP tool.

The API returns the refusal, and the open block's input can be cut off, so don't assume it's complete. The refusal can still carry a token to use in a retry of your own.

Without streaming, the outcome differs. A non-streaming request that has no schema is retried at this same point.